REVIEW.md in the anthropics/anthropic-sdk-java repository opens its list of Important findings with two items. The first is any violation of the repository's `CLAUDE.md`, and the reviewer is told to "Quote the rule" when reporting it. The second is a new public name, parameter or option that the pull request (PR) description does not list. Both are reported at the Important level, as functional bugs are.